A revenue analyst spent an afternoon settling with Claude what "won" and "pipeline" mean for her company, and she doesn't want to repeat that next month. The roi-attribution skill in the Common Room plugin keeps the agreed definition as text that she can paste into a later session. Each answer then opens with `Definition: <name>`, followed by any overrides that apply to that question only.

When she later asks about a whole quarter across many reps, the skill changes the order of work. For window-wide questions, meaning a quarter or more or many reps, it sizes the rep actions before proposing the definition. The reason it gives is to avoid asking the user to confirm timing rules that can't be applied.